A finance analyst at a meal-kit company builds a before/after chart of Claude API spend for the menu-planning agent. "Before" came from one reporting API in daily buckets. "After" came from another in hourly buckets, cut off mid-hour at the moment he ran the query. The two halves are not comparable.

Confirming savings in the usage and cost reports calls for four conditions:

1. Both sides are read from the same API.
2. Both use the same bucket width, the time span each row of data covers.
3. Both ends of each range fall on bucket boundaries.
4. `ending_at` is at or before a `data_refreshed_at` value already seen.

He should pull both periods again under those rules. The read belongs after cutover, and it holds only where the agent's traffic is attributable, which a shared API key can prevent.